Elliot keeps all his configuration in a dotfiles repository, and `~/.claude/settings.json` is a symbolic link to `claude-settings.json` there. While Claude Code tidies that repository in `auto` mode, it stops to ask about this one file, despite an allow rule that matches it.

When a user, project or local settings file is itself a symbolic link, Claude Code protects the file it points to. In the modes that route protected-path writes to the classifier, the model that reviews actions for the user, a write to that file prompts the user instead, even when an allow rule matches. Elliot reviews the change and answers the prompt.

One exception applies. If the target's own path is also that of a settings file, such as `.claude/settings.json` in another folder, the write goes to the classifier as other protected-path writes do.